A market research tool has an agent gathering reviews of phones, tablets and laptops, each in its own script on the primary thread. The analyst no longer needs tablets but wants the other two to finish, so stopping everything would waste work.

A Claude Managed Agents session with async tools (beta, header `managed-agents-2026-04-01`) handles this through a request to the agent. The client sends a `user.message` event such as "End the tablet review script." The agent can list the thread's open scripts and end one of them, and the server then closes that script's open calls. The agent might not do as asked. If the tablet script must end, the client sends `user.interrupt`, which ends every open script of the threads that it reaches, including the phone and laptop scripts on the same thread.